**New to this API. Are the money values in the effective spend limits report always US dollars?**

Don't assume so; read the `currency` field on each row. The Claude API's List Effective Spend Limits endpoint (`GET /v1/organizations/spend_limits/effective`, beta, for Claude Enterprise organizations only) sets `currency` to the ISO 4217 code of your organization's billing currency, for example `"USD"`.

That one code is the unit for both monetary fields in the row: `amount`, the member's effective limit, and `period_to_date_spend`, what the member has spent in the current period. Both are expressed in the currency's minor unit, which is cents when the code is USD. Because they share a unit, you can compare a row's spend with its limit directly.